**Adaptive thinking: data handling at a glance**

Adaptive thinking on Claude Platform has Claude determine, for every request, whether to think and for how long. Its data handling entries are these:

| Item | Status |
| --- | --- |
| Zero data retention | Eligible (restrictions apply to Covered Models) |
| HIPAA | Eligible |

One endpoint is named as applicable to both rows: `/v1/messages`. The Covered Models restriction is attached to the zero data retention status.